# One Dashboard in Three Conditions: Default, Narrow Screen and Print

A dashboard styled by the build-dashboard skill (`/build-dashboard`), part of the Data Analyst plugin in Anthropic's anthropics/knowledge-work-plugins repository, has base rules and two media queries. A media query is a block of CSS that applies only under a stated condition, here a narrow viewport or printing.

**Default.** The `.dashboard-container` is centered with `margin: 0 auto` and limited to `max-width: 1400px`. Text uses the system font stack `-apple-system, BlinkMacSystemFont, 'Segoe UI', Roboto, sans-serif`. The dark `.dashboard-header` is a wrapping flex row with `justify-content: space-between`. Chart canvases stop at `max-height: 300px`.

**Narrow screens.** The breakpoint is `@media (max-width: 768px)`, which changes direction and column counts.

**Print.** The `@media print` block changes backgrounds, widths, visibility and page breaks.

| Element | Default | 768px or narrower | Print |
|---|---|---|---|
| Body background | `var(--bg-primary)` | no override | white |
| Container | `max-width: 1400px` | no override | `max-width: none` |
| Header | wrapping flex row | `flex-direction: column` | no override |
| Filters | flex row | `flex-direction: column` | `display: none` |
| KPI row | `repeat(auto-fit, minmax(200px, 1fr))` | `repeat(2, 1fr)` | no override |
| Chart row | `repeat(auto-fit, minmax(400px, 1fr))` | `1fr` | no override |
| Chart container | shadowed card | no override | `break-inside: avoid` |
| KPI card | shadowed card | no override | `1px solid #dee2e6` border, no shadow |

The two queries treat filters differently: a narrow screen stacks them, while print removes them. KPI cards become two fixed columns at the breakpoint and trade their shadow for a border on paper. Charts become a single column at the breakpoint and are kept from splitting across printed pages.